**I'm new to organization webhooks on the Claude API. Once I register a URL, does it get everything Anthropic emits, or do I choose?**

You choose. In this beta feature (header `webhooks-2026-10-07`), an endpoint receives only the event types listed in its `enabled_events`, which you set when creating or updating it. The event groups include:

- **User profile events:** Anthropic restricts or bans one of your user profiles, or that restriction or ban ends. Delivery of these isn't live, and Anthropic doesn't send them.
- **Encryption key events:** your key management service (KMS) keeps refusing one of your customer-managed encryption keys, or the key works again.
- **Customer-owned storage events:** one of your buckets fails Anthropic's daily check, or passes it again.

Other event types appear under `enabled_events` in the API reference for creating an endpoint.